A department chair has been asked to assemble a few experts to watch over participants' safety in one trial. All the volunteers so far work on the protocol, and she wonders whether that is acceptable.

The clinical trial protocol template in the clinical-trial-protocol skill of Anthropic's anthropics/healthcare repository defines a Safety Monitoring Committee (SMC) as a small group of experts who review data from a particular study, with at least two members independent of the protocol. To meet that definition, her group needs two or more people from outside the protocol. Generally, independent investigators and biostatisticians should be included.

The SMC's primary responsibility is to monitor participant safety. It considers study-specific data along with relevant background information about the disease, the intervention and the target population under study.